**Do I need to leave the support chat tab open so I don't lose my place?**

No, close it whenever you like. Each reply from Anthropic support shows up in the support messenger and is also emailed to you. The email goes to the address on the Claude account you were signed in with at the moment you started the conversation, so check that inbox if you use more than one account.

Chat and email are a single thread. If you answer the email, your message continues the same support conversation, and you never have to go back to the messenger window to keep things moving.